What happens on a Saturday night when the checker crashes? A developer for a catering company had no answer. Her service vets kitchen managers' prompts against the current menu before Claude handles them, and its formats and signature checks were finished.

An AI security server for Inference hooks, a Claude Enterprise feature, also has to account for operational semantics: how the feature behaves in service, beyond the request and verdict schemas and signature verification.

The circuit breaker is one example. Sustained failures attributable to the server trip it, contact stops, and the **Failure handling** choice applies to every inspected request. With **Block the request**, users are blocked until it resets. Starting 3 minutes after the trip, Anthropic sends a background test prompt at most about once per minute, and a valid verdict resets the breaker. Changing any Inference hooks setting ends those checks; turning **Enforce verdicts** back on then resets it.